Go 1.25 is the minimum version for the Go weather server in the Model Context Protocol (MCP) "Build an MCP server" tutorial, and any higher version also qualifies. Anyone without Go can download and install it from go.dev at https://go.dev/dl/. After installing, verify the installation from a terminal before creating the project:

```bash
go version
```